**Q: Our team does only patent work. I assume the ip-legal setup interview skips the brand monitoring questions for us?**

That's correct. Part 6 (Brand protection) of the `cold-start-interview` skill in Anthropic's ip-legal plugin, from the claude-for-legal repository, is optional and trademark-only, and it is skipped if the user does not practice trademark. A trademark practitioner is asked four things:

- **Watched marks:** a list of marks monitored for third-party use, or "none — reactive only."
- **Watch jurisdictions:** US, EU, UK, or global via a watch service.
- **Watch service:** Corsearch, CompuMark, internal review of new trademark filings, or none.
- **Monitoring cadence:** weekly, monthly, quarterly, or on-demand.

The answers are recorded in the practice profile under `## Brand protection`.